**Characters, bytes and entries: the units behind credential limits**

Validation code for Claude Tag Bundle credentials can go wrong by using the right number with the wrong unit. The Claude Tag API (beta, Claude Enterprise organizations only) measures its text and list fields in three ways, and it rejects anything out of range with a `400` that has no error code.

**Characters.** Only `display_name` is counted this way, up to 255.

**Entries.** `allowed_hosts` needs 1–100, and the `headers` of a `bearer` credential need 1–16. The optional `path_prefixes` list allows 8.

**Bytes.** The remaining text fields use this unit, from smallest cap to largest:

| Bytes | Fields |
| --- | --- |
| 128 | Each `path_prefixes` entry, and a header's `name` |
| 1–512 | `username` |
| 4,096 | Each of `token_endpoint`, `issuer`, `audience`, `subject` and `scope` |
| 8,192 | A header's `value`, and `password` |
| 65,536 | `key`, and `private_key` |

`path_prefixes` is limited twice, once on its count and once on the size of each entry, so a check needs both tests. In Python, `len()` on a string counts characters, and a byte limit calls for encoding first:

```python
def path_prefixes_fit(path_prefixes):
    return len(path_prefixes) <= 8 and all(
        len(prefix.encode()) <= 128 for prefix in path_prefixes
    )

def password_fits(password):
    return len(password.encode()) <= 8192
```

Three of these limits also have a floor of 1. An empty `allowed_hosts`, `headers` or `username` is refused just as an oversized one is, whereas an empty `path_prefixes` list is valid and matches every path.